Halfway through a spoken conversation about a grant proposal, a biology postdoc decides he would like a different model to handle the rest of the discussion, and he does not want to start over. Claude's voice mode allows this. Since the beta update of July 23, 2026, voice mode runs on Claude Opus, Claude Sonnet and Claude Haiku, and a user can change among them mid-conversation. He opens the model picker, the control for choosing which model answers, selects the one he wants, and keeps talking. One condition applies: Claude Opus and Claude Sonnet come with paid plans. On the Free plan, voice mode includes Claude Haiku only, so a switch to either of the other two requires a paid plan.